**Can I count or read survey answers from the activity feed?**

*My plan was to tally `claude_survey_response_submitted` events for a response total and pull the answers out of them too. Will that work?*

Neither part works reliably. In the Claude Compliance API, `GET /v1/compliance/activities` returns `claude_survey_response_submitted` when a member submits a response to an in-app survey their organization is running, and `survey_id` says which survey it was. The record leaves out the content of the response, so the answers aren't there to extract. Counting is also unsafe, since a retried submission can generate several records for a single response, and a raw tally may run high. An organization admin can download the answers as a CSV file, an action logged as `claude_survey_responses_exported`.